**Q: What's the least-effort way to get prompt caching into my existing Claude API integration?**

You have two quick routes. Prompt caching lets repeated requests reuse a shared prefix at the cache-read price, and breakpoints mark where the cached prefix ends.

The first route is automatic caching, which places those breakpoints for you.

The second is the Claude API skill that ships with Claude Code. It can add caching to code you already have from a single prompt. Run this in Claude Code:

```text
/claude-api add prompt caching to this integration
```

Either way, setup is small. It is worth doing early, because in Anthropic's cost measurements prompt caching was usually the largest lever, and it cuts spend without touching output quality.